**Q: Our deploy script fails review because someone insists Google Cloud needs its own spelling of the Claude Fable 5.2 ID. True?**

No. For the latest Claude models, the Claude API ID works as written on both Claude Models on Google Cloud offerings, Google managed and Anthropic managed. The same string is also used on Microsoft Foundry and Claude Platform on AWS. Amazon Bedrock is the exception, because its IDs carry a prefix:

| Model | Claude API, Google Cloud (both), Foundry, Claude Platform on AWS | Amazon Bedrock |
| --- | --- | --- |
| Claude Fable 5.2 | `claude-fable-5-2` | `global.anthropic.claude-fable-5-2` |
| Claude Haiku 5.5 | `claude-haiku-5-5` | `anthropic.claude-haiku-5-5` |

Your script only needs a separate value when it targets Bedrock.